**How much extra will I be billed for the virtual machine behind a Claude Code cloud session?**

Nothing extra. The cloud VM, the isolated virtual machine where Claude clones your repository and does its work, carries no separate charge. Cloud sessions do still consume usage, though. Every Claude Code cloud session counts toward your plan's usage limits, together with the rest of what you do in Claude and in Claude Code. Keep this in mind when you run several sessions in parallel, since each of them counts. Cloud sessions come with Pro, Max, Ultra, and Team plans, and with Enterprise seats that include Claude Code.